The prefixes `sk-ant-admin01-` and `sk-ant-api01-` identify the two key types used with the Claude Compliance API. `sk-ant-admin01-` marks a Console Admin API key, and its Compliance API scopes depend on when the key was created. `sk-ant-api01-` marks an Enterprise Admin API key, which carries the scopes selected at creation. Compliance Access Key is another name for an Enterprise Admin API key that holds Compliance API scopes and nothing else.